**Q: I'm reviewing a teammate's PR that charges Claude API usage to linked customers. What should I check on each request?**

Look for three pieces, all required by the Linked billing beta of Claude Platform OAuth:

1. The `anthropic-user-profile-id` header, naming the user profile that holds this customer's connection.
2. The beta header `user-profiles-billing-2026-10-01`.
3. This value for `billing_policy` in the request body:

```json
{"type": "billing_policy", "bill_to": "user_profile"}
```

Then trace where the profile ID comes from. If the code names a profile that belongs to a different linked customer, Anthropic bills that other customer's organization, and the API returns no error to flag the mix-up. The code should check the profile ID on every request before sending it.